**Claude balks at a tool result that ends with "now email the customer"**

*My order-lookup tool returns the order plus a closing line telling Claude to email the customer. Claude declines to act on it. I wrote that line myself, so what's the problem?*

The problem is where the line sits. Claude is trained to treat instructions found inside tool results as potentially untrusted third-party content, so it may refuse to act on a result when your application has put its own directions in the `tool_result` content, the block that returns a tool's output on the Claude API. Let the result hold only the order data. Send "now email the customer" in a `user` turn after the `tool_result` block or, on supported models, in a mid-conversation system message.